RNA interference and biomolecular condensates are the "Landmark" examples of basic science in the Optimization Function Selection skill of Anthropic's bio-research plugin. They earn the label by scoring high on both axes of the skill's Basic Science framework: how much was learned and how general the object of study is. The skill cautions that such projects are rare and that scientists should not expect every project to get there, though they should aim to score well on at least one axis.